**The loop exited cleanly, but the agent was not done**

No exception was raised, the event loop simply ran out, and the program reported success while a long tool call was still in progress. In Claude Managed Agents, several minutes with no event can lead the server to close the stream without an error, and connections can drop as well. A client serving a session with async tools must treat either ending as a cue to reconnect and to fill the gap from the event history, repeating this until the turn is over.